A fitness coaching app moved its workout-tip endpoint from Claude Haiku 5.5 to Claude Sonnet 5.5 by changing only the model ID to `claude-sonnet-5-5`. The request still carries `"thinking": {"type": "disabled"}` so that tips come without reasoning first, and the Claude API now rejects it with a 400 error:

```text
To turn thinking off on this model, send "thinking": {"type": "between_tools"} instead of {"type": "disabled"}. The model does not think before responding. The short updates it writes between tool calls come back as thinking blocks.
```

Claude Sonnet 5.5 can turn thinking off, but it takes `"between_tools"` in place of `"disabled"`. The corrected request sends the new type at `high` effort or lower:

```json
"thinking": {"type": "between_tools"},
"output_config": {"effort": "high"}
```

If the endpoint uses tools, the app should expect those updates as `thinking` blocks and send them back unchanged.